Setting `max_tokens` to 8,000 and the thinking budget to 8,000 as well breaks a rule of the Claude Messages API: the budget must come in under `max_tokens` so the reply has space. The floor is 1,024 tokens. A pairing that satisfies both limits looks like this in Python:

```python
max_tokens=8000,
thinking={"type": "enabled", "budget_tokens": 5000},
```

Even valid numbers draw a 400 error from Claude 4.7 and later models, which have no support for this deprecated form. The feature these values configure is called extended thinking.